A ski-resort conditions bot copies its whole request to a second Claude model whenever the first is unavailable. The second model answers with a 400, and the developer suspects the replayed `thinking` blocks and prepares to delete them.

Read the error text first. On the Claude API, a target model can reject the request's `thinking` configuration. That 400 comes from request validation, and its text names the field. It is not a binding failure, meaning it has nothing to do with the checks that tie a thinking block to its model and its preceding conversation. A block that the new model cannot read is dropped without an error.

Keep the same `messages`, thinking blocks included, and use a `thinking` setting and message shapes that each model in the route accepts. Deleting the blocks would lose that reasoning for good.